A guardrail written as an ordinary function for the Claude Agent SDK (Python) has two things to report: whether to continue, and what to say if not. One return value covers both. For an expense agent, a message matching `re.search(r"\$\d+", user_input)` produces `(True, None)`, and any other message produces `False` paired with the text to show. This is the `(allowed, message)` tuple pattern, typed `tuple[bool, str | None]`.

```python
def has_dollar_amount_check(user_input: str) -> tuple[bool, str | None]:
    if re.search(r"\$\d+", user_input):
        return True, None
    return False, "Please include a dollar amount."

allowed, rejection = has_dollar_amount_check("Lunch with Acme, $47")  # (True, None)
```